**Worked example: reviewing a pull request to claude-for-legal**

Suppose a contributor opens a pull request against Anthropic's claude-for-legal repository with three changes. Two touch a managed-agent cookbook, a directory in which `agent.yaml` defines an orchestrator and other YAML files define its subagents, called leaves. The third touches the plugins. A reviewer can judge each change against the repository's root CLAUDE.md.

**Change 1: the orchestrator in `agent.yaml` is given a write tool.** This breaks a rule. Orchestrators are limited to the local-only tools `read`, `grep`, `glob` and `agent_toolset`. A write tool, like an MCP tool, belongs on a specific subagent leaf, so the grant should go there if it is needed.

**Change 2: a tool is removed from one subagent's YAML, but the cookbook README's security table still lists it.** The table now claims a tool that the subagent doesn't have, which the second cookbook rule forbids. The security table and the comments in `agent.yaml` must both agree with what the YAML actually grants, so the reviewer asks for the table to be corrected and checks the comments as well.

According to CLAUDE.md, `scripts/lint-tool-scope.py` enforces both of these rules. The contributor can run it locally:

```bash
python3 scripts/lint-tool-scope.py
```

**Change 3: every plugin's `.gitignore` is replaced with one shared version.** Here the governing guidance is the list of things to leave alone. CLAUDE.md notes that the per-plugin `.gitignore` files differ slightly, considers the variation probably intentional, and tells contributors to ask before unifying them. If the contributor did not ask, this change should wait until they have.